**Why does a 402 from Claude's `/v1/chat/completions` say `invalid_request_error`? My request is fine, and I can't tell which billing problem the customer has.**

On that endpoint, Claude Platform OAuth linked billing (beta) refusals have a different form from `/v1/messages`. `error.type` is `invalid_request_error`, and the actual error type, such as `billing_error`, sits in `error.code`. The specific linked billing error code isn't sent at all.

Match on the HTTP status together with `error.code`. That leaves some ambiguity, because the two `402` errors look alike there and the `403` errors do too, so work through the causes of every error that fits. Take the request ID from the `x-request-id` header. One exception: a `401` for an access token uses the `/v1/messages` form and `request-id`.